Building an admin interface for Wix can draw on a component library named the Wix Design System, abbreviated WDS. Finding the APIs offered by Wix SDKs (software development kits) is a separate need, met by reference-driven API discovery. Knowledge of the WDS library and that form of API discovery are both features that the Claude marketplace listing attributes to the Wix plugin for Claude.